# How to Prepare a Request for an AI Policy in Claude

These steps set up a conversation in which Claude drafts an AI usage policy for a nonprofit, following the approach of Claude Academy's "Generate an AI policy" use case.

1. **Upload your existing policies.** This context is required. Gather whichever of these you have: data privacy or security policies, a code of ethics or values statement, a whistleblower policy, donor privacy policies, stewardship agreements or a donor bill of rights, employee handbook sections on technology use, vendor management or procurement policies, and program overviews. Claude uses them to match your current commitments and wording.

2. **Turn on web search if you want sector context.** This step is optional. With web search enabled, Claude can collect nonprofit AI governance best practices, common policy frameworks and sector-specific considerations before it writes.

3. **Ask for research ahead of the draft.** Tell Claude to use Research first to find AI policies published by other nonprofits, especially those working with vulnerable populations or youth. The aim is to learn which governance frameworks are emerging and which protections peer organizations are putting in place.

4. **Describe your organization.** Give its size, the population it serves, the sensitive data it handles, what donors expect, how skilled staff are with AI and any concerns about bias.

5. **List the sections you want.** Name governance structure, data privacy and protection, appropriate use cases, staff guidelines and ethical considerations. Within use cases, request three groups: approved applications, prohibited uses and gray areas that need case-by-case review.